As the year winds down, an advisor who serves business owners worries that a tax-saving step mentioned in a meeting long ago has been forgotten and that its deadline is approaching. He wants everything said by one household, across all their meetings, checked for such openings.

The `tax-opportunity-scan` skill in the Zocks Advisor Intelligence plugin, found in the Claude marketplace, builds a household's full tax opportunity picture from every analyzed meeting on record. It works across two horizons. One of them is current-year items with deadlines, such as deferral capacity or a second plan nobody checked. Because the scan draws on every analyzed meeting on record, older analyzed conversations are included along with recent ones.

The skill depends on Zocks' structured meeting intelligence and requires the Zocks MCP connection between Claude and Zocks. It refuses to run without it; transcript uploads and other connectors are not substitutes.